**Claude Opus 5.5 sits beside Claude Fable 5.1**

Claude Opus 5.5 does not read `thinking` blocks from any Claude Fable or Claude Mythos model. The reasoning it does accept from other models comes from Claude Opus 5, earlier Opus, Sonnet and Haiku models, Claude Sonnet 5.5 and Claude Haiku 5.5, on every platform that offers both models involved. Switching a conversation from Claude Fable 5.1 to Claude Opus 5.5 thus counts as a downgrade. The Fable blocks are dropped for that request with reason `model_binding_mismatch`, and the status is 200 whether `prefix_mismatch_behavior` is `"error"` or `"drop_block"`.